**`ClientSession` stays open around the whole Claude exchange (Python)**

`ClientSession`, from the Python `mcp` package, wraps the `read` and `write` pair that `stdio_client` yields for a local Model Context Protocol (MCP) server. Initializing, listing tools, building the Anthropic SDK's tool runner and awaiting the final message all happen inside both `async with` blocks. Installing `"anthropic[mcp]"` provides the helpers and requires Python 3.10 or later.

```python
from anthropic.lib.tools.mcp import async_mcp_tool
from mcp import ClientSession
from mcp.client.stdio import StdioServerParameters, stdio_client

client = AsyncAnthropic()


async def main() -> None:
    server_params = StdioServerParameters(command="mcp-server")
    async with stdio_client(server_params) as (read, write):
        async with ClientSession(read, write) as mcp_client:
            await mcp_client.initialize()
            tools_result = await mcp_client.list_tools()
            runner = client.beta.messages.tool_runner(
                model="claude-opus-5-6",
                max_tokens=1024,
                messages=[
                    {"role": "user", "content": "What tools do you have available?"},
                ],
                tools=[async_mcp_tool(tool, mcp_client) for tool in tools_result.tools],
            )
            final_message = await runner.until_done()
            print(final_message)


asyncio.run(main())
```